**The assumptions and exclusions list**

The assumptions and exclusions list is a required, explicit output of the `quote-build` skill in Anthropic's Claude for Manufacturing plugin. It names any commercial term (payment, freight, packaging or liability) that was quoted against the plant's standard because the customer never stated one. It also includes any term flagged because the customer's stated version clashed with the plant's. An unstated term is never filled in silently. The skill calls the list "what protects the plant when the customer's expectations diverge later."